**Q: `classifyAllShell` in the Claude Code HIPAA sample settings. What effect does it have out of the box?**

None yet. The auto mode guidance in the README for `settings-hipaa.json`, an example file in the anthropics/claude-code GitHub repository, states that `classifyAllShell` "changes nothing until you add managed allow rules." Managed allow rules are allow rules that the organization sets in its managed settings, as opposed to rules in a developer's own settings files. If you deploy the example as `managed-settings.json` without adding such rules, expect no difference in behavior from this key. It becomes relevant only after your organization has added them.